**I'm going through what Claude can query in Apollo.io. Which of the connector's tools handle searching and lookup?**

The search and lookup tools listed for the Apollo.io connector for Claude include these five:

- `apollo_search_people`
- `apollo_search_organizations`
- `apollo_search_contacts`
- `apollo_search_sequences`
- `apollo_get_job_postings`

Four use "search" in the name and one uses "get." People and contacts have separate search tools, and Apollo's listing in the Claude marketplace uses "contacts" for people whom a user has saved. Sequences are multi-step series of outreach emails. Job postings are one of the two places, along with company data, from which the connector surfaces hiring, funding, and headcount-growth signals.